A Claude Tag Slack channel can take values from settings levels above it, so what it stores and what applies in it can differ. A default read with Anthropic's public beta Terraform provider fills `settings` with the channel's stored values alone. To get the values that apply after the higher levels are counted, with each member of `sources` naming the level of origin, a configuration sets `include_inherited = true` on `anthropic_beta_claude_tag_slack_channel`.

```hcl
data "anthropic_beta_claude_tag_slack_channel" "stored_only" {
  id                = var.channel_id
  include_inherited = false # same as leaving it out
}
```